A consultant builds internal tooling for several clients. One of them, an event planning business, creates a Slack channel per conference and wants a script that gives Claude different instructions in each, so that nobody has to fill in settings by hand.

The Claude Tag API fits that goal: it changes and audits the settings of Claude Tag, which is Claude answering mentions as a teammate in Slack. Eligibility comes first, however. The API is in beta and is offered only to Claude Enterprise organizations, so the consultant should confirm that the client is one before writing code. If so, the client needs Claude Tag set up with at least one Slack workspace or Enterprise Grid. Its primary owner creates an Enterprise Admin API key with the `read:claude_tag` scope, plus `write:claude_tag` for changes. Every request carries the `experimental-claude-tag-2026-10-21` beta header, which the SDK and the `ant` CLI send automatically.